Dozens of times a day, Noor, a sales manager, asks Claude in Outlook to dig up old customer emails, and she is tired of approving each search.

Claude for Outlook can stop asking on her device. Noor either selects "Always allow mailbox search" on the approval card or turns on the switch with that name in Settings. The button flips the same switch, so Settings shows its state later.

The switch does one more thing. While it is on, Claude also reads the subject, sender, date, and a short preview of up to five emails that involve or mention one person. That person is the sender of the open message or, when Noor sent the message herself, its first recipient other than her. Turning the switch off in Settings ends those lookups and brings the prompts back. The setting is stored on the device and survives signing out.